**Q: The tool has already run and I only want Claude's final answer. Can I drop the `tools` parameter from the follow-up request to keep it lean?**

Keep it in. When you send tool results back through the Claude API, the request must still include the tool schema, which is the definition of your tool, even if you don't expect Claude to make another tool call. The conversation history now contains a tool use block and a tool result block, and Claude needs the schema to understand those tool references.

In Python, pass the same schema again:

```python
client.messages.create(
    model=model,
    max_tokens=1000,
    messages=messages,
    tools=[get_current_datetime_schema]
)
```

Here `get_current_datetime_schema` is the schema for the example date and time tool.